While writing documentation for a booking assistant, a backend developer needs to know which parameters one of its custom tools accepts. The assistant runs as a Claude Managed Agents agent, and he reads it with the `anthropic_beta_agent` data source of Anthropic's Terraform provider, which is in public beta. He expects the parameters to appear as nested Terraform attributes, one for each parameter.

They do not appear that way. The parameters are described by `tools.custom.input_schema`, the JSON Schema for the custom tool's input parameters, and this read-only attribute is typed as a String. It has no nested schema, unlike its sibling `permission_policy`, which is a nested attributes object. He therefore receives the whole JSON Schema as one string value, alongside the tool's `name` and `description` strings, and reads the parameter definitions from that text.